A volunteer maintains a help bot for people who write C plugins for an open-source audio editor. Questions about memory safety are common, and she wants the smallest change that gives a declined question a second chance.

That change is server-side fallback on the Claude Messages API, a beta feature, with `fallbacks` set to `"default"`. In the Python SDK:

```python
client = anthropic.Anthropic()

response = client.beta.messages.create(
    model="claude-opus-5-6",
    max_tokens=1024,
    fallbacks="default",
    messages=[
        {
            "role": "user",
            "content": "How do I prevent buffer overflows in C?",
        }
    ],
    betas=["server-side-fallback-2026-07-01"],
)
print(response.model)
```

If a safety classifier declines the request on `claude-opus-5-6`, the API runs it again on the model that Anthropic recommends for the refusal's category. The printed `response.model` shows which model answered. Her bot still needs a message for declined questions, because a request remains refused when Anthropic recommends no model for its category.